**A Fusion write that happens twice**

When a write sent through the Fusion connector executes twice, one known cause is a script that invokes its own entry function at the bottom, on top of the call the tool already makes. A related trap is returning a result: the connector throws return values away, and only `print()` output comes back. Code placed at the top level fails outright. The Claude for Manufacturing plugin's CAD adapter reference resolves this by having scripts define `run(context)`, print what they need, and never call `run()` themselves.